# Worked example: an App Store subscriber moves from Claude Pro to Team

Priya bought Claude Pro on Claude for iOS, which means her subscription was purchased through the Apple App Store. She now wants a Team plan and would like a refund for the Pro subscription.

**The upgrade.** A Pro, Max, or Ultra subscription bought through the App Store can't be upgraded to Team in place. Priya first cancels the iOS subscription in her Apple ID settings, and only then starts the Team upgrade.

**The refund.** Because Apple processed her Pro payment, the Claude Support team can neither access nor refund that charge. She asks Apple directly:

1. She signs in at reportaproblem.apple.com with the Apple Account that made the purchase.
2. She taps "I'd like to" and chooses "Request a refund."
3. She picks a reason and clicks "Next."
4. She selects her Claude subscription and clicks "Submit."

Apple reviews the request and notifies her of its decision. The outcome isn't guaranteed, since App Store refunds are granted at Apple's discretion. While she waits, she can return to reportaproblem.apple.com at any time to see the status.

**A variation.** Suppose Priya had dropped the idea of Team and had only filed the refund request. Her subscription would still be in place, because asking Apple for a refund doesn't cancel it. To avoid future charges, she would have to cancel the subscription as a separate step.